**Q: My laptop doesn't have Node. I assume the Claude for Office setup wizard just installs it silently when it needs it?**

No, it is written to ask you first. The `/claude-for-msft-365-install:setup` wizard needs Node.js because its Steps 4 and 6 shell out to `node` and `npx`. The command tells Claude to check by running `node --version`. If Node is missing, Claude is instructed to ask the admin before installing, on the grounds that it's the admin's machine. With your agreement it uses your package manager, for example:

```bash
brew install node              # Mac
winget install OpenJS.NodeJS   # Windows
```

If you decline, the instruction is for Claude to stop the setup at that point.